**Server-side fallback stops short of resuming requests**

Server-side fallback on the Claude API doesn't cover a request that resumes a paused turn under Resumable Messages (beta header `resumption-2026-10-08`). When such a request is refused, nothing falls back, and the client starts the turn again. One exception exists: if the turn had paused at `pause_turn`, the client might be able to retry on another model instead of starting over.